steady (github.com/dgellow/steady) is the mock server that the anthropic-sdk-typescript repository points to for testing the Anthropic SDK for TypeScript. Most of the tests, though not necessarily all, require a mock server set up against the OpenAPI spec. A script in the repository starts it, and pnpm runs the tests:

```sh
$ ./scripts/mock
```

```sh
$ pnpm run test
```